Halfway through a long data-cleaning job for a retail catalog, a developer notices that the run has no spending limit. He tries to attach one through an update call.

A running session in the Claude Managed Agents beta can't gain a limit that way. A session is one run of a stored agent, and its `budget`, a hard cap on list-priced spend, is create-only. A session created with a budget can have it changed or removed later via session update. A session created without one can never have it added.

His next job therefore sets the cap in the CreateSession body, with the amount in cents (`"500"` is $5):

```json
{
  "agent": "agent_abc123",
  "environment_id": "env_abc123",
  "budget": {
    "type": "limit",
    "max_list_cost": { "amount": "500", "currency": "USD" }
  }
}
```

If $5 proves too tight, `client.beta.sessions.update` in the Python or TypeScript SDK can change it.